Before letting colleagues rely on it, Anders, a commercial lawyer at a shipping firm, wants proof that the NDA process he just saved in Claude reproduces the review he approved. He saved it as a skill named `nda-first-review`; a skill is a stored workflow that Claude runs on request.

One test run gives him a direct comparison. In his NDA playbook project, the Claude project that holds his playbook files and instructions, he starts a new chat and attaches the same NDA he reviewed originally. He types `/nda-first-review` and lays the new review beside the first one to compare them. When the next counterparty NDA arrives, the routine is identical: a new chat in that project, the new draft attached, and `/nda-first-review` typed.